**I have a hunch that people opened Claude once after our Claude Enterprise launch and never came back. Is there a way to check, and what would I do about it?**

The signal to read is members returning week over week. It is a breadth signal in Claude Enterprise analytics, meaning it measures whether usage is taking hold, and it shows whether members come back or try Claude once and stop. If the number is low, look at onboarding and expectations. A useful question is what the first session promised members. Treat the low figure as a pointer to that area and not as a verdict, since it tells you where to investigate without confirming the cause.